**Having Claude orchestrate dynamic workflows in Claude Code**

For Claude to orchestrate dynamic workflows on substantive tasks, Claude Code offers a toggle in the `/effort` slider. Two conditions must hold before it can be used: workflows can't be turned off, and the active model has to support `xhigh` effort. Despite its place in the slider, the toggle is a Claude Code setting and isn't a model effort level, so the work proceeds at the session's own level (levels besides `xhigh` need v2.1.284 or later). The setting is called ultracode.